**Q: New to Claude Code. It prints something at launch about `CLAUDE_CODE_EVEN_MORE_DANGEROUSLY_SKIP_PERMISSIONS`, but I never set anything like that. Should I worry?**

You should track it down. The notice means the variable is present in the environment that started Claude Code. Find where it's set, for example in your shell profile, and remove it.

In Claude Code v2.1.311 or later, this variable lets Bash `rm` and `rmdir` commands that target critical paths run with no prompt in `bypassPermissions` mode, so `rm -rf ~` could run without asking you. It's intended only for an isolated environment whose contents you can afford to lose. Remove it whichever wording you saw, including the ones that say `has no effect`.